**No PDF required**

Omar stores his science blog's articles as plain strings in a database. He wants Claude, called from Python on Google Cloud's Vertex AI, to answer reader questions and show where each answer came from. He has started converting every article into a PDF because he assumed source tracking only worked on those.

The conversion is unnecessary. Claude's citations feature is not limited to PDFs and also works with plain text documents:

```python
{
    "type": "document",
    "source": {
        "type": "text",
        "media_type": "text/plain",
        "data": article_text,
    },
    "title": "earth article",
    "citations": { "enabled": True }
}
```

The `source` has type `text` and media type `text/plain`, and `article_text` holds the article. The `title` and `citations` fields work as they do for PDFs. One difference to plan for: plain text returns `CitationCharLocation` objects with character positions rather than page locations.